**Sessions started in a terminal stay on the old device**

Someone who ran Claude Code from a terminal won't find those sessions on a new device after importing a zip file of their data. The settings and plugins that belong to Claude Code itself are missing from the move as well. All three are on the list of things that an export from Claude Desktop on third-party (3P) doesn't move.